**Decision guide: which optional read scope does the local Microsoft 365 connector need?**

Claude Desktop's local Microsoft 365 connector requests a standard set of read scopes by default. Some needs call for an optional scope, added in the `scope` field of the connector's `managedMcpServers` entry next to the standard scopes being kept. Start from what users want Claude to do.

**"Dates should follow my local time."** Choose `MailboxSettings.Read`. It reads the time zone of the user's mailbox, so dates in requests follow local time instead of UTC.

**"Summarize what was said in the meeting."** Choose `OnlineMeetingTranscript.Read.All`, which reads meeting transcripts and requires tenant-admin consent. Transcript requests return a permission error until it is granted.

**"Find this colleague by name."** Choose `People.Read`. A people search resolves a name to a user before a Teams chat is started, and each result carries the person's phone numbers, department, office, and company.

**"Who is this person's manager?"** Choose `User.Read.All` together with `People.Read`. It adds the manager to people search results, does nothing without `People.Read`, requires tenant-admin consent, and needs Claude Desktop 19.9903.0 or later.

**"Read my OneNote pages."** Choose `Notes.Read` for notebooks, sections, and pages in the user's own OneDrive. Choose `Notes.Read.All` for notebooks of a team, a SharePoint site, or another user that the user can open. Both need admin consent in Microsoft Entra before they are listed, and Claude Desktop 19.9903.0 or later.

**"Work with my team's channels."** Choose `Team.ReadBasic.All` and `Channel.ReadBasic.All`. They list the user's teams and those teams' channels, supplying the IDs that the channel-message tools take.

Each chosen scope must also be consented on the connector's app registration.